Unless told otherwise, Anthropic's beta Rust SDK for the Claude API handles TLS, the encryption layer of its connections, with rustls. A developer who prefers the TLS library provided by the system can swap it in through an optional setting on the `anthropic` dependency. That Cargo feature goes by the name `native-tls`, and `cargo add anthropic --features native-tls` activates it.